Marisol runs IT for a county planning office and is an organization owner in Claude for Government. Each week she compares a spreadsheet of staff against the user list to decide who gets which models and who may administer the account. Her directory already sorts people into groups such as Planners and IT Leads.

The **Group mappings** page in the organization admin portal lets those groups drive access automatically. Once a SCIM connection (automatic directory provisioning) is in place, the directory groups appear there, and Marisol can map each one to a seat tier, which sets Claude models and usage limits, and to a role, which controls access to the admin portal. She chooses from all the groups synced to the tenant, including ones other departments use, but the mappings she adds apply only to her own organization's members.